A developer at a translation agency is writing an admin page that shows how many jobs are waiting and lets staff cancel one. She plans to reuse the credential that her job-running servers already hold.

Those servers are workers for a Claude Managed Agents (beta) self-hosted environment, and their credential is the environment key (`ANTHROPIC_ENVIRONMENT_KEY`). It is the wrong one for this page. The work queue `stats` and `stop` calls are control-plane calls. They authenticate with an API key in the `x-api-key` header and take the `managed-agents-2026-04-01` beta header.

The two REST endpoints that follow this rule are:

```
GET  /v1/environments/{id}/work/stats
POST /v1/environments/{id}/work/{work_id}/stop
```

Her admin backend should make these requests from outside the worker host, since setting `ANTHROPIC_API_KEY` on that host would expose an organization-scoped credential to the agent's tool calls.